Commenting in Claude Design can be done by voice, a practice that Anthropic product designer Nate Parrott calls "Point and talk" in his July 24, 2026 article. Instead of writing a paragraph to identify an element, the user clicks on it and speaks. Dictation must be enabled on the device. The user then selects "comment" and clicks into the comment box, and the spoken words appear there as if they were being typed.